**Counting keys as a sanity check: some of my rebuilt Access Transparency leaves have 12 and others 11. Is that a bug?**

That split is expected if the 12-key ones are version `0x02` leaves carrying `user_profile_id`. In the transparency log (beta), versions `0x01` and `0x02` share the same 11 required fields. Version `0x01` stops there, with no optional field. Version `0x02` adds exactly one optional field, `user_profile_id`, which is the ID of the user profile that the accessed or preserved data was created under. When the event has it as a string, the key count rises to 12, and the key takes its sorted place between `type` and `workspace_id`:

```
..."type":"anthropic_access","user_profile_id":"uprof_01H7Z9W1CEpdPaGUP2rbg1XD","workspace_id":"wrkspc_01PaGUP2rbg1XDh7Z9W1CEpd"}
```

A version `0x01` leaf with 12 keys is a bug.